Renaming is not available for a Claude model instance that already exists in Microsoft Foundry, so pick the label carefully before selecting **Deploy**. Foundry does let you deploy the same Claude model again under another label, which is the way to keep configurations or rate limits apart, for instance between a chat application and a reporting job. The setting involved in both cases is the **Deployment name**, which defaults to the model ID and can be customized only at creation.